**Wrong points and boxes with no error after a model upgrade**

Bounding boxes or points can land in the wrong place on an image while every request to Claude Sonnet 5.6 succeeds. One cause to check is rescaling code that still holds 1,568 as the long-edge pixel limit or the visual token limit, values that fit Claude Haiku 4.5, Claude Sonnet 4, Claude Sonnet 4.5 and Claude Sonnet 4.6. Change them to 2,576 pixels and 4,784 visual tokens, which are the image limits of Claude Sonnet 5.6.